**The scratch checkout in a Claude Code eval loop**

The scratch checkout is a detached git worktree that the example loop in Claude Academy's AI-native SDLC playbook creates at each eval's `from` commit. The loop deletes `evals/` and `.claude` there, then copies in and commits the tested branch's CLAUDE.md and `.claude/`, so old code is worked on under the new configuration. Removing `evals/` keeps a run from coming across its own checks. Grading uses a copy made before any run.

```bash
cp -r evals /tmp/evals   # once, before the loop
git worktree add -q --detach /tmp/run "$(jq -r '.from' $eval)"
rm -rf /tmp/run/evals /tmp/run/.claude
cp -r CLAUDE.md .claude /tmp/run/
git -C /tmp/run add -A && git -C /tmp/run commit -q --allow-empty -m "configuration under test"
```